Anti-patterns in Agent Skill authoring are habits to avoid when writing the instructions that Claude follows on Claude Platform. Two are singled out. The first is Windows-style file paths, such as `scripts\helper.py`, which cause errors on Unix systems and should be written `scripts/helper.py`. The second is offering too many options, as in a long list of interchangeable libraries, where one default with an escape hatch for special cases should appear unless multiple approaches are necessary.